# Worked example: matching a question to List User Activity

An administrator wants to see the activity of each user in an organization on one particular day. Anthropic's beta organization analytics API has an endpoint named List User Activity, and the steps below check whether it fits the question and how it is addressed.

**Step 1: check the level of detail.** The question asks about each user separately. List User Activity returns per-user activity, so the level of detail matches.

**Step 2: check the period.** The administrator cares about a single day. The endpoint reports activity for a given day, which is the period in question.

**Step 3: write the request line.** The path runs from `/v1` through `organizations` and `analytics` to `users`, and the method is GET:

```
GET /v1/organizations/analytics/users
```

Note that `organizations` is plural in this path, although the address of the endpoint's documentation page on platform.claude.com uses the singular: `/docs/en/api/beta/organization/analytics/users`.

**Step 4: plan for pages.** List User Activity uses cursor-based pagination. In this style of paging, a long list arrives in portions, and a cursor marks the position where the following portion begins. The administrator should therefore be ready for the day's per-user activity to span more than one page, and should move through the pages by cursor to collect the whole list.